**`browser_batch` time limit for Claude in Chrome**

`browser_batch`, a call used by Claude in Chrome, was given more time in Claude Code 2.1.326, released November 16, 2026. A long call received 150 seconds to answer, where the earlier limit had been 90 seconds. The purpose of the increase was to lose fewer results that had already finished.